**Q: Some Zoom Phone user scopes seem to end in `:admin` or `:master` and some have no ending at all. Which user endpoints come with the plain version?**

In the Zoom plugin's granular OAuth scopes reference (in Anthropic's `knowledge-work-plugins` repository), the Zoom Phone Users endpoints fall into two groups.

Five areas list an unsuffixed scope alongside the `:admin` and `:master` versions: a user's profile, profile settings, calling plan, shared access setting, and customized outbound caller ID numbers. Getting a profile, for instance, lists `phone:read:user`, `phone:read:user:admin` and `phone:read:user:master`.

Three areas list only `:admin` and `:master`: listing phone users, the batch operations (batch add users and batch property updates), and user policy. Listing users, for example, shows `phone:read:list_users:admin` and `phone:read:list_users:master` and nothing unsuffixed.